**Decision guide: Claude Mythos 5 or another current Claude model**

Size limits do not separate these choices. Claude Mythos 5, Claude Fable 5.2, Claude Opus 5.6, Claude Sonnet 5.6 and Claude Haiku 5.5 all have a 1M-token context window and a 128K maximum output. Eligibility, price, recency of knowledge and thinking defaults are what differ.

**Is your organization verified?** Only organizations approved through Anthropic's verification programs, such as the Cyber Verification Program, can use Claude Mythos 5. An organization without that status applies to whichever program matches its use case.

**How recent must the model's knowledge be?** The reliable knowledge cutoff is the date through which a model's knowledge is most extensive and dependable. For Claude Mythos 5 it is January 2026, and its training data cutoff falls in the same month. Claude Fable 5.2 and Claude Haiku 5.5 reach June 2026. Claude Opus 5.6 and Claude Sonnet 5.6 reach October 2026.

**What can you spend?** Base prices per million tokens, input then output:

- Claude Mythos 5: $10 / $50
- Claude Fable 5.2: $8 / $40
- Claude Opus 5.6: $4 / $20
- Claude Sonnet 5.6: $2 / $10
- Claude Haiku 5.5: from $0.10 / $0.50

**Which thinking defaults do you expect?** Adaptive thinking lets a model choose how much to think, steered by the effort parameter. It is always on for Claude Mythos 5, Claude Fable 5.2, Claude Opus 5.6 and Claude Sonnet 5.6, while Claude Haiku 5.5 offers adaptive thinking without the always-on label. On the Claude API, effort defaults to `high` for Claude Mythos 5 and Claude Fable 5.2, and to `medium` for the other three.